# How a `server.json` File Describes a Package in the MCP Registry

The MCP (Model Context Protocol) Registry supports several package types, among them npm, PyPI, NuGet and Cargo (Rust). Each type has its own method for verifying ownership of the package. The Registry is currently in preview, so breaking changes or data resets may occur before general availability. Issues are reported at https://github.com/modelcontextprotocol/registry/issues.

An MCP server is described in a file called `server.json`. The Registry's examples have five top-level fields, `$schema`, `name`, `title`, `description` and `version`, plus a `packages` array. Each entry in that array holds `registryType`, `identifier`, `version` and `transport`.

The `registryType` field names the package type:

| Package type | `registryType` value |
|---|---|
| npm | `"npm"` |
| PyPI | `"pypi"` |
| NuGet | `"nuget"` |
| Cargo (Rust) | `"cargo"` |

A Rust server shows the whole layout:

```json
{
  "$schema": "https://static.modelcontextprotocol.io/schemas/2025-12-11/server.schema.json",
  "name": "io.github.username/widget-mcp",
  "title": "Widget",
  "description": "Rust-native MCP server",
  "version": "0.3.0",
  "packages": [
    {
      "registryType": "cargo",
      "identifier": "widget-mcp",
      "version": "0.3.0",
      "transport": {
        "type": "stdio"
      }
    }
  ]
}
```

Here the server is named `io.github.username/widget-mcp`, while the package is identified as `widget-mcp`. The version `0.3.0` appears both at the top level and inside the package entry, and the transport type is `stdio`. For Cargo packages, the official crates.io registry (`https://crates.io`) is currently the only registry supported.